"The Founder's Playbook: Building an AI-Native Startup," a guide from Anthropic, includes an exercise on user data in its Scale stage chapter. The founder gives Claude a summary of the product's interaction data covering three things: what has been collected, how long it has been collected, and what is known about how users engage with the product over time. Claude is then asked to identify the three highest-signal behavioral patterns in that data and to design a feedback loop that turns each pattern into a systematic model improvement.